**`phase_ended` after an archive**

`phase_ended` closes a phase of a dynamic workflow run in Claude Managed Agents (beta). Once the session is archived, the `phase_ended` of a phase that was still open is not delivered on the event stream, and neither is the run's `workflow_run.status_ended`. Both events can still be read: list the session's events to find them.